Measurably better evaluation scores are what every round of work on a prompt for Claude should produce. A round consists of applying prompt engineering techniques and then re-evaluating to check that the results improved, and the rounds continue until the performance satisfies you. These two repeated activities are steps four and five of the five-step prompt engineering cycle in Claude Academy's course Claude with Google Cloud's Vertex AI, coming after goal setting, the initial prompt and the first evaluation.